**How long does a transcript really live in an Enterprise Frontier Safeguards (EFS) S3 bucket? And do review summaries follow the same clock?**

The Terraform variable `transcripts_expiry_days` sets the transcript clock. It defaults to 28 and accepts a whole number from 1 to 28. Leave it at the default unless Anthropic gives you another number.

Expiry is not immediate removal. An expired transcript becomes a noncurrent version of the object, and that version expires 3 days later.

Review summaries use whichever is shorter, `transcripts_expiry_days` or `review_expiry_days` (the variable for review files, default 2555). With both defaults, a summary therefore expires after 28 days.